# How to Return Results for Parallel Tool Calls with the Anthropic Python SDK

On the Claude API, one assistant turn can hold several `tool_use` blocks, each a request to run one of your tools. These steps follow a Claude Cookbook recipe (March 5, 2025) that gave `claude-sonnet-5-5` a `get_weather` tool and a `get_time` tool.

**1. Read the response by block type.** The model may emit a thinking block first, so the loop over `response.content` needs branches for `thinking` and `redacted_thinking` as well as `text` and `tool_use`.

```python
for block in response.content:
    match block.type:
        case "text":
            print(block.text)
        case "tool_use":
            print(f"Tool: {block.name}({block.input})")
        case "thinking" | "redacted_thinking":
            pass
        case _:
            raise ValueError(f"Unexpected block type: {block.type}")
```

In the recorded run, "What's the weather and time in San Francisco?" produced both calls in one turn.

**2. Write a dispatcher** that runs a tool by name. The two functions here return fixed values.

```python
def get_weather(location):
    return f"The weather in {location} is 72 degrees and sunny."

def get_time(location):
    return f"The time in {location} is 12:32 PM."

def process_tool_call(tool_name, tool_input):
    if tool_name == "get_weather":
        return get_weather(tool_input["location"])
    elif tool_name == "get_time":
        return get_time(tool_input["location"])
    else:
        raise ValueError(f"Unexpected tool name: {tool_name}")
```

**3. Append the assistant turn, then one user message with all results.** Each `tool_result` points to its call through `tool_use_id`.

```python
tool_calls = [block for block in response.content if block.type == "tool_use"]
MESSAGES.append({"role": "assistant", "content": response.content})
MESSAGES.append({
    "role": "user",
    "content": [
        {
            "type": "tool_result",
            "tool_use_id": tool_call.id,
            "content": process_tool_call(tool_call.name, tool_call.input),
        }
        for tool_call in tool_calls
    ],
})
```

**4. Send the messages again.** Having received both results together, `claude-sonnet-5-5` needed a single follow-up response: "In San Francisco, CA it's 12:32 PM. The weather is sunny and 72°F."